**Q: I've been a trial lawyer for years, and a colleague told me the Trellis plugin for Claude goes beyond looking up cases and can help size up opposing counsel or check out an expert. Did she get that right?**

She did, going by the plugin's Claude marketplace listing. The listing says that Trellis enables four kinds of work: legal research, judge and opposing counsel analytics, expert witness vetting, and motion drafting "grounded in real precedent". Your colleague's two examples correspond to opposing counsel analytics and expert witness vetting. The listing ties all four uses to Claude's direct access to what it calls the largest state trial court dataset in the U.S.